**Q: Can you lose an MCP role without resigning, say by going quiet for a long time?**

Yes. SEP-2148 (MCP Contributor Ladder, created 2026-01-15) allows involuntary removal from roles in the Model Context Protocol project in two cases: code of conduct violations and sustained non-participation. In either case the role may be revoked following appropriate review processes, so a review comes before the revocation.

If you already know that you cannot stay active, stepping down is the alternative. You notify the relevant leadership, help transition ongoing work, and move to emeritus status, which recognizes your past contributions and lets you return to active status later with abbreviated re-onboarding.